`thinking_delta` and `signature_delta` are the delta types that build a thinking block when a Claude Messages API response with thinking is streamed. A `thinking_delta` carries text for the block's `thinking` field. A `signature_delta` comes just before `content_block_stop`, and its `signature` field holds the signature that the API uses to verify the block's integrity.

```sse
event: content_block_delta
data: {"type": "content_block_delta", "index": 0, "delta": {"type": "signature_delta", "signature": "EqQBCgIYAhIM1gbcDa9GJwZA2b3hGgxBdjrkzLoky3dl1pkiMOYds..."}}
```